The finance team at a logistics company has had Claude build budget spreadsheets and board slide decks for months. Their Primary Owner, Raj, downloaded a copy of the organization's Claude data and went looking for those documents. They weren't there.

Nothing went wrong with the download. An organization data export, which Primary Owners of Team and Enterprise plans can run, leaves out the Word, Excel, PowerPoint, and PDF files that Claude creates. To keep them, the people who asked for the files should download them from the chat itself while they're still available. An Enterprise organization that uses the Compliance API has a second possibility, because it may also be able to retrieve these files that way. On a Team plan, Raj's step is to ask the analysts to save each file from its conversation.